**Letting Claude act as a service account inside a perimeter**

To act as a service account, Claude's federated identity has to request credentials for it, and a VPC Service Controls perimeter around the service account's project can refuse that request. Allowing it opens credential requests for service accounts across the project, while IAM grants determine which ones the identity may actually act as. A thief holding the identity's credentials isn't blocked by the perimeter, since no network is excluded. For a Claude Tag Google Cloud identity connection, this is the ingress rule on `iamcredentials.googleapis.com`.